**PR opened, Claude Code scheduled task didn't fire, History shows nothing. Where do I look?**

Check three things on the pull request. These apply to GitHub triggers on Claude Code cloud scheduled tasks, which are in research preview.

1. **Fork**: pull requests from forks don't start sessions.
2. **Draft**: opening or updating a draft doesn't start a session by default. Choose **Ready for review** or **All pull request events** as the trigger's event if you want a session when the draft is marked ready.
3. **Write access**: if the repository is public, both the PR's author and whoever caused the event (by adding a label, for instance) need write access.

An empty **History** list is expected in all three cases, because events skipped for these reasons aren't shown there.